"Transient errors are retried" is an item in the audit checklist of the eval-audit-and-sweep skill, published with Anthropic's "Picking the Right Model" workshop. It tells Claude to check whether an eval harness retries when it receives rate-limit and overloaded responses. The checklist explains that unretried transient errors appear as spurious failures and can make one model, or one time of day, look systematically worse than another. It also says to record the retry count for each trial, so that retries can be excluded from latency metrics.